The `/disable` command of the legal-builder-hub plugin, part of Anthropic's claude-for-legal GitHub repository, turns off a community skill with a file rename:

```
SKILL.md  ->  SKILL.md.disabled
```

Once the file carries the new name, Claude no longer discovers the skill as an active one. Nothing else is taken away, since the skill's files, references, templates and config all stay where they were. The command applies only to community skills that were installed through the hub.